**Our Claude Code traffic goes through a company proxy. Can I group requests by session without reading each request body?**

Claude Code 2.1.86, released March 27, 2026, added an `X-Claude-Code-Session-Id` header to its API requests for this purpose. A proxy can aggregate requests by session from that header alone, with no body parsing.

A second header arrived a day earlier and serves a different need. Claude Code 2.1.84 (March 26, 2026) added `x-client-request-id` to API requests for debugging timeouts. Use the session header when you want per-session grouping, and look at the client request header when you are investigating a timeout. Run `claude --version` on the machines behind the proxy to confirm that they have the release that introduced the header you need.